A Claude Code installer older than v2.1.205 could complete a download and leave behind a binary that wouldn't run, because it mistook one operating system for Linux. That system was FreeBSD. The installer now reports the platform as unsupported there instead of fetching a Linux build, since Claude Code ships no prebuilt FreeBSD binary.